Arjun's company hosts both ordinary Zoom meetings and a tutoring app built on the Video SDK, and he wants one function that starts receiving live data from either. The Zoom plugin in Anthropic's knowledge-work-plugins repository includes a low-level RTMS connection example that does this. It is Node.js code using the `ws` and `crypto` modules. From the webhook payload it takes `server_urls` and `rtms_stream_id`, then picks whichever ID is present:

```javascript
const WebSocket = require('ws');
const crypto = require('crypto');

async function connectRTMS(webhookPayload) {
  const { server_urls, rtms_stream_id } = webhookPayload;
  const idValue = webhookPayload.meeting_uuid || webhookPayload.session_id;
  // ...
}
```

Meetings and webinars supply `meeting_uuid`, while Video SDK sessions supply `session_id`. The fallback lets Arjun's single function serve both products.